To keep its history tidy, a code-review bot removes last turn's reminder and rewords it before each new request to Claude Fable 5.1. The reminders are turn-scoped system messages, meaning `role: "system"` entries with `clear_at: "next_user_message"` (beta, header `mid-conversation-system-clear-at-2026-08-21`).

That tidying does damage. Deleting or rewriting an earlier turn-scoped system message is an edit to earlier turns, and it invalidates the thinking blocks that came after it. Those are the `thinking` blocks returned in Claude Fable 5.1's assistant turns. The Claude API's prefix check passes such a block only while everything before it, including every earlier message, is unchanged.

The bot should only add to the history: a new copy of the reminder after each tool-result message, with old copies untouched. The API clears those by itself once a later user message exists, and cleared copies cost no input tokens.